**Q: If I use Anthropic's sample prompt to build my own QA checklist with Claude, does it produce the checklist straight away?**

No, the prompt from the Education Report "How people check Claude's work" has Claude interview you before writing anything. It tells Claude to ask four or five short questions in one round, covering what the work product is and who reads it, what a great version does that an okay one doesn't, how these usually go wrong, and what you'd be most embarrassed to get wrong. If you supply a good example, Claude is told to read it before drafting.

Claude then turns your answers into five to eight questions specific to your work, with the most important first, for delivery as a reusable skill. The prompt also says: "Don't add numbers, thresholds, or rules I didn't give you."